**Checking which side jobs finished**

Ravi, a site reliability engineer, has four helpers examining different services in one Claude Code session. He has been jotting down which ones are done, and he is confused that some entries disappear from view sooner than others.

The `/tasks` command in Claude Code shows this for background subagents, the delegated assistants that run concurrently with the main conversation. A subagent that completes stays listed, marked done and sorted below running work. It remains for 30 seconds, or longer if Ravi messaged it. If he has its detail view open, that view stays open when the subagent finishes.

Unsuccessful runs are treated differently. Subagents that fail, and those that Ravi stops, leave the `/tasks` list.